**Q: Can Claude Code add or remove notebook cells, or only overwrite them?**

It can do all three. NotebookEdit, the Claude Code tool that changes Jupyter notebooks cell by cell, has three edit modes that decide what happens to the target cell, which is identified by its `cell_id`:

* `replace` overwrites the cell's source. This mode is the default.
* `insert` adds a new cell after the target. It requires `cell_type`, set to either `code` or `markdown`.
* `delete` removes the target cell.

For `insert`, the position depends on whether a `cell_id` is given. With one, the new cell lands after that cell. Without one, the new cell goes at the start of the notebook.